A macOS or Windows host gets refused by Claude Desktop, and so does a Linux host lacking an acceptable version of the preinstalled remote server and Claude Code, once a device has `sshHostProgramsPreinstalled` set to `true`. The refusal doesn't shut anything down: an existing remote server on that machine continues, and work under it carries on. That server is out of reach, however, for any device where the key is on, which is worth planning for before enabling it for SSH remote sessions.